**`web_search_tool_result` block (Claude Messages API)**

`web_search_tool_result` is the content block that holds the outcome of a `web_search` server tool call. Its `tool_use_id` starts with `srvtoolu_`. Its `content` takes one of two forms: an array of `web_search_result` items, or a `web_search_tool_result_error` object. Every item has `encrypted_content`, `title` and `url`, and may have `page_age`.

```json
{
  "type": "web_search_tool_result",
  "tool_use_id": "srvtoolu_01",
  "content": [
    {
      "type": "web_search_result",
      "encrypted_content": "...",
      "title": "Example page",
      "url": "https://example.com"
    }
  ]
}
```